A developer who wants to know whether a newer Claude model will help or hurt a workload can find out before moving traffic. The deciding step sets the candidate's score and cost per completed task beside those of the current model. Four steps come before it, in order: checking the candidate for data retention requirements, following its migration guide, auditing existing prompts against it, and trying several effort levels on it. Together these five steps make up the upgrade test that Anthropic recommends for the Claude Platform.